A credit union's web developer edits his demo assistant's system prompt to be more concise, reloads the chat, and sees no change. In the CopilotKit finance assistant quickstart from Anthropic's claude-quickstarts repository, the agent is created once and referenced by ID on every session, so editing a file alone doesn't update it. Changing the agent's definition takes three steps:

1. Edit the file, such as `agents/financial-assistant.md`.
2. Run the command bare, with no arguments:

```sh
ant apply
```

3. Restart the server.

A bare `ant apply` reconciles every file that the lockfile, `claude-lock.json`, tracks, and publishes a new version of the same agent. The restart is needed because the server pins sessions to the lockfile's version. Apart from such changes, there is no reason to run `ant apply` again.